Claude keeps asking for the same train timetable over and over in a Java commuter app. The trouble began when the developer started editing the conversation on every pass. The app uses the SDK's tool runner (beta), which executes tools for `claude-opus-5-6` and normally maintains the history.

Modifying the runner's messages takes over message history for that iteration, so the runner appends neither the assistant message nor the tool results. Keeping the conversation valid becomes your job, in three parts. Append the assistant message and a tool result yourself if the turn should count. Change state only conditionally, so the loop can still exit when there are no tool calls. Finally, bound the loop: Java uses `.maxIterations()`, Python and TypeScript use `max_iterations`, C# and PHP use `maxIterations`, and Go uses `MaxIterations`.